**When is `thread` simply the wrong choice for async tools?**

Two situations call for sending the conversation to the Claude Messages API without `thread`.

The first is slow work. Message threads are short-lived, so a call that runs for minutes can outlast its thread, and the request carrying the late result (the one delivered afterward) then returns a 404 error. Skip threads if that would happen to most of your late results.

The second is compaction at a token threshold. If a call is still running at a `compaction` block, drop `thread` for that conversation. Starting a thread at the block doesn't help: a late result on a thread that starts at a `compaction` block is expected to return the 404 `thread_not_found` error.